# Questions and Answers: Cost, Plans and Fit When Connecting a Tool

These answers describe what the build-connector skill in Anthropic's Small Business plugin instructs Claude to do during discovery, the search for an existing way to connect an owner's tool.

**Which result does the skill rank highest?**
A match among Claude native connectors or in the MCP Registry. In that case the entire job is walking the owner through the connection. Zapier is searched only when neither yields a match.

**When does Zapier suit the need?**
It fits lookups or actions done on demand, low volumes, and situations where the other choice is a fragile custom build. It fits poorly when large volumes of historical data must be pulled, or anywhere a per-task cost would mount, because Zapier bills per task.

**How does the owner learn the cost?**
Claude is to read `zapier.com/pricing.md` for plan tiers and task billing before committing to Zapier, and the estimate goes in front of the owner.

**Can `zapier.com/llms.txt` be used to search for an app?**
No. That file and `zapier.com/.well-known/ai-catalog.json` are machine-readable indexes Zapier publishes of its discovery surfaces (MCP, SDK, app directory). They serve as a map of where to look.

**Why check the owner's plan with the vendor early?**
API access is frequently gated to higher tiers, so the owner's subscription may not include it.

**What else is checked once a vendor API is found?**
Claude is to establish the auth method, the rate limits, the specific endpoints needed, support for writes and the changelog. OAuth and tokens are fine, while password-only auth gets flagged. Rate limits show whether a daily pull is viable, and the changelog indicates reliability. SDK docs, tutorials and marketing pages are passed over.